Replies from Claude sit in memory for a while in an auction-catalog tool, until a cataloger opens the lot and the C# code finally reads their fields. The developer would rather learn about a malformed reply at the moment it arrives than on a cataloger's screen.

The delay comes from a default of the Anthropic C# SDK. In rare cases the Claude API might return a response that doesn't match the expected type, and the SDK doesn't throw at that point. The mismatch appears only as an `AnthropicInvalidDataException` when the affected property is directly accessed. Calling `Validate` on the result checks upfront that the response is completely well-typed:

```csharp
var message = await client.Messages.Create(parameters);
message.Validate();
```

Placing that second line directly after the request moves the check to the catalog tool's intake step, before the message is stored for later viewing.